`CLAUDE_CODE_PLUGIN_PREFER_HTTPS` is an environment variable that controls how Claude Code clones a plugin marketplace given as a GitHub `owner/repo`. Setting it to `1` skips the SSH attempt:

```text
CLAUDE_CODE_PLUGIN_PREFER_HTTPS=1
```

Without it, the default applies. Claude Code clones over SSH when an SSH key for GitHub looks configured, and it falls back to HTTPS if that clone fails.